**The `compact_20260112` edit with a trigger and a pause**

`compact_20260112` is the edit type that opts a Claude Messages API request into threshold compaction, a beta feature sent with the `compact-2026-01-12` header. It goes in the `edits` list of `context_management`. In the Python form shown here, `trigger` sets compaction to begin at 100,000 input tokens, and `pause_after_compaction` halts the request after compaction so that the application can reinsert recent turns behind the summary.

```python
context_management = {
    "edits": [
        {
            "type": "compact_20260112",
            "trigger": {"type": "input_tokens", "value": 100000},
            "pause_after_compaction": True,
        }
    ]
}
```